When everyone working in a repository should have Claude check its own changes for vulnerabilities in local Claude Code sessions, the work is split between the repository and each teammate. Every teammate runs this once for each clone:

```text
claude plugin install security-guidance@claude-plugins-official --scope project
```

The repository's part is an `enabledPlugins` entry committed in `.claude/settings.json`, which names the security-guidance plugin:

```json
{
  "enabledPlugins": {
    "security-guidance@claude-plugins-official": true
  }
}
```